**Summaries and signatures in Claude's thinking blocks**

Summaries and signatures belong to the blocks that carry thinking, Claude's reasoning before an answer, in a Claude API response. The summary stands apart from the full thinking for billing purposes. Writing it has no charge, while the full thinking is billed as output tokens. If a thinking block from an earlier turn stays in the context, it counts as input at the length of the full thinking, and the summary's length doesn't set that figure.